Sessions in Claude Managed Agents (beta) are stateful resources. A session is what a developer creates to run tasks with an agent, referencing the agent by ID, and its transcript persists until you delete it. This retention behavior is part of the data handling terms for Managed Agents, which is not eligible for zero data retention (ZDR) apart from self-hosted Managed Agents under Legacy ZDR.